Speed is one benefit of AI, and a scientist could spend it on finishing an unchanged project earlier. Another choice is to use AI to raise the ambition of the idea itself. A 2-minute lesson makes this argument in AI Fluency for Scientists, the beta course on Claude Academy, where it appears as number 32 under the title "Think more ambitiously: level up your ideas."